**Troubleshooting live artifacts in Claude Cowork**

**An older Cowork artifact opens but won't let me edit it.**
If it was made in Claude Cowork before August 19, 2026, it is a live artifact. Live artifacts keep working, stay in the Artifacts view, and can be opened and shared, but editing them in place isn't possible. Republish it as a new artifact from its "Share" dialog to make changes.

**I can't tell which of my artifacts are live artifacts.**
Select "Artifacts" from the sidebar and look for the "Cowork" label, which marks each live artifact. To narrow the view, use the "Filter by" dropdown at the top right.

**A colleague opened my shared live artifact and part of it shows an error.**
A shared live artifact runs on the viewer's access rather than yours. When your colleague opens it, the artifact connects to their connectors and their data sources. Any part that depends on a data source they can't access displays an error in place of your data.

**The steps I'm following don't match my screen.**
Check the message box. When the "Chat" and "Cowork" options are no longer there, you have the new Claude experience that combines chat and Cowork. Some steps for working with live artifacts may look different in it.